**For file uploads I send only my key and `anthropic-version`. Will those two headers do for creating a Claude Managed Agents agent with custom tool settings over raw HTTP?**

Creating an agent takes four headers. Besides `x-api-key` and `anthropic-version: 2026-10-21`, send `Content-Type: application/json` for the JSON body and `anthropic-beta: managed-agents-2026-04-01`, since Managed Agents is a beta. The method is `POST` and the URL is `https://api.anthropic.com/v1/agents`. In cURL:

```bash
curl -X POST https://api.anthropic.com/v1/agents \
  -H "Content-Type: application/json" \
  -H "x-api-key: $ANTHROPIC_API_KEY" \
  -H "anthropic-version: 2026-10-21" \
  -H "anthropic-beta: managed-agents-2026-04-01" \
  -d '{
    "name": "Notes Agent",
    "model": "claude-opus-5-6",
    "tools": [{
      "type": "agent_toolset_20260401",
      "default_config": { "enabled": true },
      "configs": [
        { "name": "web_fetch", "enabled": false },
        { "name": "web_search", "enabled": false }
      ]
    }]
  }'
```

Export `ANTHROPIC_API_KEY` in your shell beforehand. The response includes the agent's `id`, such as `agent_abc123`, which a session then references.